**I logged the result of `await client.beta.messages.toolRunner(...)` and got an object, not a sentence. How do I pull out the text?**

That object is the final message. In the Anthropic TypeScript SDK, awaiting the tool runner (a beta feature that runs your tools when Claude calls them) gives you that message, and the answer sits in its `content` blocks. Loop over `finalMessage.content` and read `block.text` from each block whose `type` is `"text"`.

```typescript
const finalMessage = await client.beta.messages.toolRunner({
  model: "claude-opus-5-6",
  max_tokens: 1024,
  tools: [getWeatherTool],
  messages: [{ role: "user", content: "What's the weather like in Paris?" }]
});

for (const block of finalMessage.content) {
  if (block.type === "text") {
    console.log(block.text);
  }
}
```

Here `client` is `new Anthropic()`, and `getWeatherTool` is a tool defined with `betaZodTool()` or `betaTool()`.